**Q: How do I stop Claude Code from loading all my claude.ai connectors? I'd like a permanent setting.**

Set `disableClaudeAiConnectors` to `true` in any Claude Code settings scope:

```json
{
  "disableClaudeAiConnectors": true
}
```

This turns off the claude.ai connectors (MCP servers added in claude.ai) that Claude Code fetches itself, which is how they arrive in terminal, VS Code, JetBrains and Agent SDK sessions.

Cloud sessions are an exception: the cloud host delivers the connectors there, and those stay on even with the setting at `true`. The desktop app's local and SSH sessions also differ. They honor the setting only from managed settings that reach the session, on Claude Desktop v6.6395.0 or later, and some connectors that Anthropic adds with no sign-in stay on.